**Self-test: rejoining a running Managed Agents session from PHP**

Each statement concerns Claude Managed Agents sessions, used through `$client->beta` in the Anthropic PHP SDK. Decide whether it is true or false before reading the answer.

**1. After a dropped connection, list the past events and then open the stream.**
False. The stream comes first: `$client->beta->sessions->events->streamStream($session->id, requestOptions: ['transporter' => $streamingClient])`, where `$streamingClient` is `new GuzzleHttp\Client(['stream' => true])`. It buffers while open. Listing the history is second, and reading the live stream is third.

**2. The same event may appear in both the listed history and the stream.**
True, which is why the client records IDs from the history:

```php
$seenEventIds = [];
foreach ($client->beta->sessions->events->list($session->id)->pagingEachItem() as $event) {
    $seenEventIds[$event->id] = true;
}
```

**3. The ID array is read-only once tailing begins.**
False. In the live loop, `isset($seenEventIds[$event->id])` leads to `continue`, and every event that passes the check has its own ID added to the array.

**4. Events in the history need no further handling once their IDs are stored.**
False. A tool call whose evaluated permission is `ask` is paused for approval. If the history holds such a call with no confirmation and no result, the client still owes it an allow or deny, sent as `ManagedAgentsUserToolConfirmationEventParams::with(result: 'deny', toolUseID: $event->id)` or the same with `'allow'`. Unattended runs deny.

**5. A custom tool call marked `deny` should receive an error message as its result.**
False. For an `agent.custom_tool_use` event, which requests a tool that your code executes, read `evaluated_permission` before doing anything. A `deny` is never run and never answered, while an `ask` must be confirmed before the tool runs.